**No stated transition period for static keys**

Defense Access customers in Anthropic's Cyber Verification Program get until December 15, 2026 to leave static credentials behind, with conditional use of API keys in the meantime. Another access level lists neither that deadline nor any interim key provision. There, every approved person and every workload must use short-lived credentials that the deployment platform's own native identity service issues and manages, on each platform in use. That level is Red Team Access.